**`document_index` in Claude citations**

`document_index` is the field in a Claude API citation that identifies which document the cited passage came from. It is 0-indexed, and it counts over the list of all document content blocks in the request, spanning every message. The count does not restart with each message. If the first user message holds two documents and a later user message holds a third, their indices are 0, 1 and 2, and a citation to the third carries this value:

```json
{"document_index": 2}
```